The second occurrence of the same error is the signal to write something down. A team using Claude Code can adopt this as a working rule for deciding when a correction becomes a standing instruction: once Claude has made a particular mistake twice, the fix is recorded where Claude will read it at the beginning of every later session. That place is the repo's CLAUDE.md file.